After a user permanently removes a finding from Claude Security, the Compliance API feed (`GET /v1/compliance/activities`) shows which finding went and which scan project had held it. An abridged record looks like this:

```json
{
  "type": "claude_security_finding_deleted",
  "finding_id": "find_...",
  "scan_project_id": "spj_...",
  "access_via": "owner"
}
```

The two IDs are regular string fields, whereas `access_via` is optional and may be missing or null. Permanent deletions of findings by users are logged under the type `claude_security_finding_deleted`.